**I want one Claude Code session with none of my skills active. Does `--disable-slash-commands` do that? The name sounds like it only affects commands.**

It covers both. Despite the name, the Claude Code CLI flag `--disable-slash-commands` disables all skills and all commands for the session:

```bash
claude --disable-slash-commands
```

The scope is the session you launch with the flag, which fits what you're after: a single run without skills. Be aware that it is all-inclusive, so your commands go away together with your skills for that session. It takes no value, and the command above is all you need to type.